Before approving a budget, the finance director of a home-goods chain wants to know whether an AI helper that chats with shoppers has moved sales for anyone else. He asks his e-commerce manager for numbers.

She finds two in Anthropic's article "Building commerce agents with Claude," which announced its commerce agent blueprint. Anthropic reports that retailers running shopping agents on Claude have seen carts up to 35% larger and shoppers 60% more likely to complete a purchase. A shopping agent is an assistant inside a retailer's app or website that searches the catalog, compares products and builds the cart.

In her memo she labels both figures as Anthropic's claims. She also keeps the words "up to" in front of 35%, because that number is the high end of the cart-size gains retailers have seen, not a typical result.